Suppose a prompt to Claude says "write a well-organized analysis" and the team wants every analysis to look alike. That sentence is an abstract instruction, and Anthropic recommends something more effective: paste a sample of the finished output into the prompt and ask Claude to follow it. Showing the target shape this way is called constraining with examples. It belongs to the same family of consistency techniques as specifying an exact output format, grounding answers in retrieval and chaining prompts.